**Resending a Python request after hopeless tool JSON**

Sometimes a Python client cannot report bad tool input back to Claude, because the stream failed before the `tool_use` block finished and no `tool_use_id` is available. The only recovery is to re-issue the request, a limited number of times. This happens with `eager_input_streaming` tools, whose input the Claude API does not validate, when the JSON is wholly unparseable. The failure surfaces as a `ValueError` from the SDK's stream iterator, and catching it requires a guard around the full `with client.messages.stream(...)` block.